Cache write tokens in Claude API prompt caching are priced above base input tokens, and the multiplier depends on the TTL, the time an entry lives. A write with the 5-minute TTL costs 1.25 times the base input price. A write with the 1-hour TTL costs 2 times the base input price.